On his first day with Claude, Kenji, a sales manager, doesn't know which add-ons suit his job or how to link his team's chat and office suite. He would rather be asked questions than hunt through menus.

Claude Cowork has a guided setup for this. In a new conversation, he types the following and presses enter:

```
/setup-claude
```

Claude then leads him through setup inside the conversation. Kenji picks his role first. Next he installs a plugin matched to it; a plugin is a package of skills, connectors, and slash commands for a role. Finally he connects the tools that the plugin uses, such as Slack, Google Workspace or Microsoft 365, and whichever other systems his role works in.